Two architects settle a design change while walking to lunch. Later their firm's shared AI agent seems unaware of the decision, and Mei, the project lead, wants to know why.

Lesson 1 of Anthropic's "Building effective human-agent teams" (June 24, 2026) explains it: work in public and give agents broad context. Anthropic says agents build their understanding entirely from the text a team makes searchable, namely Slack, code, docs and meeting notes. Private messages, hallway conversations and restricted documents can't provide agents with context. In the article's words, "For an agent, if it's not written down and accessible, it doesn't exist." The fix for Mei follows directly: the lunchtime decision has to be written into a channel, doc or meeting note that the agent can access. Teams at Anthropic share information proactively and openly for this reason.